The model-update skill in Anthropic's anthropics/financial-services repository includes balance sheet and cash flow updates in its Plug New Data step. It tells Claude to cover four items in the financial model: cash and debt balances; share count, including buybacks and dilution; actual capex (capital expenditure) against the estimate; and changes in working capital.